Every marker in a hidden-object game appears mirrored vertically: an item near the top of the artwork gets its hotspot near the bottom. The developer's rendering code counts y upward from the lower-left corner, and she passed Claude's positions into it unchanged.

Coordinates from the Claude API use the standard image convention. The origin `(0, 0)` is the top-left corner. Moving right increases x, and moving down increases y. A point such as `(30, 20)` therefore lies close to the upper-left corner of the picture.

Her x values already agree with her renderer, so only y needs flipping, in Python:

```python
y_up = image_height - y
```

Claude's numbers are pixels in the image after Claude resizes it, so `image_height` must describe that same resized image, without padding. Resizing the artwork before upload keeps the two identical.